A 1.1× premium applies to US-only inference in data-residency workspaces, and Claude Code's cost figures account for it starting with version 2.1.239. A user in such a workspace who runs `/cost`, reads the cost in the status line, or sets `--max-budget-usd` is working with an estimate that already has the 1.1× multiplier in it. Anthropic's Claude Code changelog records this under 2.1.239.